**Q: I'm adding hand-written code to anthropic-sdk-typescript for an API feature that hasn't shipped yet. Which branch do I target, and what do I do when its history changes under me?**

Target the feature's own branch. Under the rules the Claude SDKs and the CLI share, written in the repository's CLAUDE.md contributor file, an unreleased API feature has its own branch, and hand-written work for that feature goes against it. Expect the history to change, because those branches get force-pushed. The file says to rebase with this command:

```sh
git rebase --onto <new-base> <old-base-sha>
```

Here `<old-base-sha>` is the commit your work was based on before the force-push, and `<new-base>` is the base you are moving it onto.